An IT administrator at a university wants Terraform to describe how a Bundle is attached to her department's Slack channel, and she is about to paste in the channel's identifier as the target. That is the wrong value. In the Anthropic Terraform provider's `anthropic_beta_claude_tag_bundle_target` data source, the target is the Bundle Target, the attachment itself, and its identifier is never the identifier of the Slack channel or workspace.

The Bundle Target identifier starts with `btgt_`. Attach Bundle and List Bundle Targets both return it, so she takes it from one of those two. It goes into the required `target_id` argument, and the read-only `id` attribute holds the Bundle Target's identifier as well.

```hcl
data "anthropic_beta_claude_tag_bundle_target" "department" {
  bundle_id = "capp_..."
  target_id = "btgt_..." # from Attach Bundle or List Bundle Targets
}
```